Before a Team or Enterprise organization can send Claude Code cloud sessions to its own infrastructure, two things must be true, because this public beta starts switched off. Cloud sessions have to be enabled for the organization, and an Owner has to opt in to self-hosting. The Owner does so at claude.ai/admin-settings/cloud-environments, the **Cloud environments** admin page, by switching on the setting named **Allow self-hosted environments**.